**`strict: false` with a `plugin.json` present**

`strict: false` in a Claude Code marketplace entry means the entry can't add components to a plugin that has its own `plugin.json` manifest. If the entry declares any of `commands`, `agents`, `skills`, `hooks`, `outputStyles`, or `themes`, Claude Code treats that as a conflict. One such field is enough. The plugin then fails to load, and the message reads `Plugin <name> has conflicting manifests`. The default for `strict` is `true`, so this case arises only when the entry sets it to `false`.